**When stop sequences help on the Claude API**

Stop sequences, the strings passed in `stop_sequences` that halt generation when they appear in the output, are useful in two situations. One is when you know exactly what the tail of a valid response looks like, so that its closing string can be registered as the point to stop. The other is catching and preventing runaway errors, where a marker string ends generation before the model spends more output tokens.